**Q: When the policy monitor reads one of our saved impact assessments, what is it actually pulling out?**

From each PIA (Privacy Impact Assessment), the sweep mode of the policy-monitor skill extracts six things: the data categories processed, the purposes, the third parties or subprocessors involved, retention periods, implications for user rights, and any conditions placed on the processing. It then flags anything on that list that isn't present in the current privacy policy commitments, which are recorded in the plugin's config under `## Privacy policy commitments`. The skill belongs to the privacy-legal plugin in Anthropic's claude-for-legal GitHub repository, whose outputs are drafts for attorney review rather than legal conclusions.